Making code easier to read without changing what it does is the aim of one of the six agents in the PR Review Toolkit, a pull request review plugin in the Claude plugin marketplace. Clarity improvements that keep existing functionality intact come from the agent called Code Simplifier.